**The `inspection-to-capa` skill: purpose, steps and outputs**

Claude for Manufacturing, a plugin in the GitHub repository anthropics/claude-plugins-official, includes a skill called `inspection-to-capa`. It is the plugin's Chain 2 and joins two member skills, `ncr-writeup` → `root-cause-capa`. The skill describes its route as the path from "we found a bad part" to "we fixed the reason, and we can prove it." The chain ends on the 8D, an eight-discipline corrective-action report, and on a redacted customer pack.

The skill is meant for requests such as "run the CAPA chain," "take this nonconformance through to an 8D" or "inspection to CAPA," and for any request for the full corrective-action workflow. It requires no connector. Where Microsoft 365 or the ERP (Oracle NetSuite or Infor M3) is connected, it reads them, and otherwise it works from pasted findings and file exports.

A run begins with a finding: inspector notes, an inspection export, an operator report or a customer complaint. The finding can arrive in conversation, through Microsoft 365 or as pasted text. Seven steps make up the chain:

1. An inspection result or a suspect lot starts it.
2. The nonconformance is written.
3. History is searched for the same problem.
4. Prior tickets, inspection data and production history are read together on one timeline.
5. Ranked candidate causal chains are proposed.
6. The 8D is drafted.
7. The customer-facing pack is produced with a redaction pass.

The chain also has seven outputs. They are the nonconformance report (NCR) in the plant's controlled template, the containment plan ordered by urgency, the recurrence finding with whether the previous fix held, the ranked candidate causes with their discriminating tests, the drafted 8D, the evidence appendix and the redacted customer pack.